**Which metrics can be the target?**

*Short one. Eval hill-climbing on a Claude-powered app: what can I aim it at, and is there a catch?*

There are three targets. With `/claude-api hillclimb`, which iteratively improves an app against a fixed eval, you can push the quality score up, push cost down or push latency down. Quality is the usual target, though cost or latency is chosen just as often.

The catch applies to cost and latency: quality has to hold while they drop. A change that makes the app cheaper or faster but lowers the eval's quality score does not meet the goal.